**Verified assessment in the Claude Certification Program**

A proctored exam is one taken under supervision. Every exam in Anthropic's Claude Certification Program is proctored, and each is delivered through Pearson Professional Assessments. Before beginning, test takers have to validate their identity. Passing candidates are issued a digital badge through Credly by Pearson.

Anthropic's reasoning for these controls starts from how the credentials are used. They feed into decisions of two kinds. Inside the Claude Partner Network, Anthropic's network of partner firms, the number of certified practitioners a firm has determines its standing. Outside it, the counts are relevant to companies vetting the people who will work on their systems. As Anthropic put it, "A credential can only support those decisions if the assessment is rigorous and validates a person's applied skills."

Pearson supplies its global assessment and credentialing infrastructure to the program. In Anthropic's certification announcement of July 23, 2026, Pearson's President of Enterprise Learning and Skills, Vishaal Gupta, framed the problem this way: "AI is moving faster than most people's ability to build the skills to use it confidently, and that gap is exactly what verified assessment is built to close." He went on to claim a first for Anthropic, saying it had built the first proctored certification among AI labs to use the same trusted infrastructure for skills, credentials and verified outcomes that Pearson uses across professional licensure.